**Q: For a small typo in a finished Word lesson plan, surely the `k12-lesson-plan-creation` skill has Claude fix the generated document directly?**

It does not. On its Word path, the skill (anthropics/k12-teacher-skills) tells Claude never to edit a generated document directly and never to write layout code. Every change goes into `lesson.json`, the file all the lesson's documents are made from, and the documents are then re-rendered, which the skill describes as instant.

The skill also tells Claude not to open, cat, head or grep the renderer scripts, meaning everything in `scripts/`. Its stated reason is that their behavior is fully specified by `rendering/docx.md`, so reading the script code adds nothing to those instructions.